Searching her memory for how to get recurring work out of Claude, a backend developer named Priyanka recalls that Claude Code had something called routines. Then a teammate mentions routines in Slack, and she assumes they are the same thing seen from two places. She wants a weekly task that the team owns and that isn't tied to her personal account.

They are two separate features. The Claude Code feature formerly named routines is now called cloud scheduled tasks, and those run under an individual user's account. Routines in Claude Tag, the second generation of the Claude app in Slack, are scheduled or run-once tasks that run under the agent identity, meaning the service accounts Claude acts with. Because Priyanka wants the work kept off her own account, a Claude Tag routine fits, and she asks Claude in the team channel to set one up.